`scores.tsv`, inside the `trajectory/` folder of `.claude/hillclimb/<flow>/`, holds the per-case mean of the primary metric with one column per round. It belongs to an eval hill-climbing loop, where a Claude-powered app is changed and rerun against a fixed eval each round. The report builder derives the file, and both the full and the lite builder do so. Its values cover the primary metric, even when the eval grades several.